A developer is writing a terminal coding helper in Python that prints Claude's reply live, and wants it to recover cleanly when a safety classifier stops a reply midway. That event is a streaming refusal, and the Anthropic Python SDK exposes it on the final message:

```python
client = anthropic.Anthropic()
messages: list[anthropic.types.MessageParam] = [
    {"role": "user", "content": "How do I avoid use-after-free bugs in C?"}
]

with client.messages.stream(
    model="claude-opus-5-6",
    max_tokens=1024,
    messages=messages,
) as stream:
    for text in stream.text_stream:
        print(text, end="", flush=True)
    response = stream.get_final_message()

if response.stop_reason == "refusal":
    messages.pop()
    print("\n[This response was stopped. Try rephrasing your message.]")
else:
    messages.append({"role": "assistant", "content": response.content})
```

The loop over `stream.text_stream` prints text as it arrives. Since the stop reason comes only at the end, the code calls `stream.get_final_message()` before deciding anything. On a refusal, `messages.pop()` drops the declined user turn and a notice is printed. Otherwise the assistant's content joins the history for the next request.